Two conditions frame the retention status of cached Claude prompt prefixes. The first is the endpoint, because the data handling terms apply to `/v1/messages`. The second is the model, because Covered Models are subject to restrictions. With those two points kept in view, the status of prompt caching for zero data retention (ZDR) is Eligible.